**Past or live: choosing a Python call for a thread's events**

Whether you want what an agent already did or what it is doing now decides the Python SDK method in Claude Managed Agents (beta). A timeline of finished activity, with each event's `type` and `processed_at`, comes from iterating the list call:

```python
for event in client.beta.sessions.threads.events.list(
    thread.id,
    session_id=session.id,
):
    print(event.processed_at, event.type)
```

Activity in progress needs a `with` block around `client.beta.sessions.threads.events.stream(thread.id, session_id=session.id)`. In either case, pass the session thread's ID as the positional argument and name the session with the `session_id` keyword.